**Q: Do Claude fast mode requests count against my normal rate limit? And what do I see if I go over?**

Requests in fast mode, the premium option for higher output tokens per second, are governed by a rate limit of their own, kept apart from the standard rate limits. Your standard limit therefore doesn't tell you how much fast mode room you have.

Going past the fast mode limit gets you a `429` error. The response carries a `retry-after` header, which tells you when capacity is available, so use it to time the next attempt.

One platform differs: on Claude Models on Google Cloud (Google managed), rate limits and quotas are managed by Google Cloud.